Working out where a figure in an unfamiliar workbook comes from means following its formulas and assumptions. A question such as "What assumptions drive the gross margin forecast?" returns an answer with clickable cell-level citations, each of which takes the reader to the cell it refers to. Requests to explain a formula or show how a number was derived are answered the same way by Claude for Excel, the Excel add-in for Pro, Max, Team, and Enterprise plans.